**Lecture notes: color and surface in Anthropic's frontend prompt for Claude**

**1. The shape of the prompt.** Anthropic's sample system prompt for frontend work is one block inside `<frontend_aesthetics>` XML tags. It begins with a diagnosis spoken to Claude: its outputs converge toward the generic, or "on distribution." Four focus areas follow (typography, color and theme, motion, backgrounds), and then a list of generic AI-generated aesthetics to avoid:

```text
Avoid generic AI-generated aesthetics:
- Overused font families (Inter, Roboto, Arial, system fonts)
- Clichéd color schemes (particularly purple gradients on white backgrounds)
- Predictable layouts and component patterns
- Cookie-cutter design that lacks context-specific character
```

**2. Palette.** The prompt ranks two approaches to color. A palette with dominant colors and sharp accents performs better than a timid one that spreads its colors evenly. Claude is told to commit to a cohesive aesthetic and to keep it consistent with CSS variables. IDE themes and cultural aesthetics are the suggested sources of inspiration.

**3. Backgrounds.** A solid color is treated as the default to move beyond. The goal is atmosphere and depth, reached through layered CSS gradients, geometric patterns, or contextual effects matched to the overall aesthetic. Gradients are therefore encouraged as a technique, while the purple-on-white scheme is the particular cliché to skip.

**4. Variety.** The closing paragraph asks Claude for unexpected choices that feel designed for the context, and for variation across light and dark themes, fonts and aesthetics.

**5. Where it applies.** The snippet goes in a system prompt. Someone doing frontend design outside the Claude API can turn to Claude Design, a product with a canvas and design tools where Claude produces designs and revises them interactively.